Counting tokens generates no reply, yet on the Claude API it can still be rejected with a 400. Say your code edited a tool definition partway through a conversation with `claude-sonnet-5-6`, a model with preserved thinking. Thinking blocks produced before the edit no longer match what precedes them, so they fail the prefix check, and the count can come back as "The block is bound to a different conversation". The control for this case is the one that Messages requests use: `thinking.block_binding.prefix_mismatch_behavior`. It is a beta setting, so the token counting request must also send `anthropic-beta: thinking-binding-controls-2026-08-01`.